**`--trust-workspace` takes no value**

The `--trust-workspace` flag of Claude Code's `claude ultrareview` (accepted from v2.1.309) trusts a folder for one run and takes no value. If something other than a flag follows it, such as a PR number or `false`, no review starts, the exit code is 1, and the message is ``Ultrareview did not start: `--trust-workspace` takes no value``. Put the PR number or base branch before the flag:

```bash
claude ultrareview 1234 --trust-workspace
```

If you don't trust the folder, leave the flag out.